**Q: I'm mapping our Claude deployments to whoever grants Enterprise Frontier Safeguards. Who handles which platform?**

Enterprise Frontier Safeguards (EFS) has three routes, and the platform decides which one you take:

* **Amazon Bedrock:** access comes through AWS.
* **Claude Models on Google Cloud (Google managed):** access comes through your Anthropic account team. Without an account team, contact the Anthropic sales team at https://claude.com/contact-sales.
* **Claude Platform, Claude Platform on AWS and Claude Models on Google Cloud (Anthropic managed):** you apply in the Verification Portal, Anthropic's site for applying to programs.

Look closely at any Google Cloud deployment, because the Google managed and Anthropic managed versions follow different routes.